Draup for Sales, a plugin in the Claude marketplace, brings Draup's account and market intelligence into an AI assistant, according to Draup's listing. The stated purpose is to let sellers and account teams research any company in the flow of work instead of switching between tools. A user asks about an account or an industry, and the answer is grounded in Draup's proprietary data.